Two teammates at a podcast-hosting company compare notes. One scripted a request giving Anthropic the name of a future Google Cloud Storage bucket and got back an "External Storage". The other sees a "storage destination" in the Claude Console and wonders whether a second thing now exists, and whether either one is the bucket.

Both names refer to the same record, and neither is the bucket. Customer-owned storage, part of Enterprise Frontier Safeguards (beta), keeps a workspace's Sealed Safety Data in a bucket in your own cloud account. Registering a bucket through the Admin API creates an External Storage, Anthropic's record of that bucket, which the Claude Console labels a storage destination. Nothing is created in Google Cloud at this point. The record exists so that the Claude Console can fill in the Terraform commands, and applying the Terraform file is what later creates the bucket.